**Activities load, notices and items don't**

*Our admin tool on Claude Platform on AWS reads `/v1/compliance/activities` fine using `ListComplianceActivities`. I thought that was the general read permission for everything under `/v1/compliance/`. Why are review notices and review items refused?*

`ListComplianceActivities` maps to one route only, `GET /v1/compliance/activities`. The review routes have their own AWS IAM actions, which begin with `Reveal`. Reading notices with `GET /v1/compliance/review/notices` requires `RevealAccountComplianceReviewNotices`, and reading an item with `GET /v1/compliance/review/items/{id}` requires `RevealAccountComplianceReviewItem`. Add whichever your tool calls:

```text
aws-external-anthropic:RevealAccountComplianceReviewNotices
aws-external-anthropic:RevealAccountComplianceReviewItem
```

Watch the endings: `Notices` is plural and `Item` is singular. All three actions are Management events in CloudTrail, the classification for control-plane operations, even though they authorize `GET` requests.